Setting up a Google Cloud Storage bucket for Enterprise Frontier Safeguards (EFS, in beta) customer-owned storage involves permissions at two levels. At the project level, Project Owner is sufficient. Without it, you need `roles/storage.admin`, `roles/cloudkms.admin`, `roles/iam.roleAdmin`, and `roles/serviceusage.serviceUsageAdmin` together. Changing policies takes a separate role on the Google Cloud organization, one that Project Owner lacks: `roles/orgpolicy.policyAdmin`.